To open a Claude Code terminal session with the experimental Code Mode turned on, a user puts an environment variable in front of the `claude` command. The launch line from Anthropic's November 23, 2026 changelog reads:

```
CLAUDE_CODE_EXPERIMENTAL_CODE_MODE=1 claude
```

Before running it, the user should be on Claude Code 2.1.331 or later and have checked the requirements. The variable that switches the feature on, with the value `1`, is `CLAUDE_CODE_EXPERIMENTAL_CODE_MODE`.